**What holds when organization settings are unreachable**

While Claude Desktop is still loading an organization's settings, or can't reach them at all, two kinds of limits in Code stay in force, because the app recalls them from a previous launch. They are the admin restrictions on the built-in browser and those on saved SSH passwords. Version v6.6395.0, released 2026-11-17, made this change, which doesn't apply to third-party deployments.